**`hookSpecificOutput` JSON for a Claude Code `PreToolUse` hook**

`hookSpecificOutput` is the object in which a Claude Code `PreToolUse` hook returns its decision about a tool call. It names the event in `hookEventName` and can carry `permissionDecision`, `permissionDecisionReason`, `updatedInput` for modified tool parameters, and `additionalContext`. That last field is a string added to Claude's context alongside the tool result.

```json
{
  "hookSpecificOutput": {
    "hookEventName": "PreToolUse",
    "permissionDecision": "allow",
    "permissionDecisionReason": "My reason here",
    "updatedInput": {
      "field_to_modify": "new value"
    },
    "additionalContext": "Current environment: production. Proceed with caution."
  }
}
```